Projection Assumptions, a section of the report built by the initiating-coverage skill in Anthropic's anthropics/financial-services repository, is divided into three parts. Revenue by product takes 1,000-1,500 words, geographic revenue takes 500-800 words, and other key assumptions take 500-700 words. The template for each major product category calls for a CAGR (compound annual growth rate), 8-12 detailed points with quantified drivers, year-by-year growth assumptions and key risks. Each major region receives a CAGR and 6-8 detailed points.